**Q: "Client-side" and "server-side" keep coming up for Claude API tools. In practice, what's my job in each case?**

For a client-side Anthropic-provided tool, the work is shared. Anthropic defines the tool's name, its schema and the pattern in which Claude uses it, and it also supplies reference implementations. Your harness, meaning the application code that handles Claude's tool calls, carries out the execution.

For a server-side tool, your job shrinks to one step: declare it in `tools`. It runs entirely on Anthropic infrastructure, and Claude handles the rest. The text editor is a client-side example that your code must execute, while web search is a server-side example that needs only the declaration.